A university department on a Claude Enterprise plan wants its seasonal student assistants kept off mobile access while faculty carry on using their phones. Blocking the whole organization would go too far, but Enterprise plans, and only those, can apply a mobile app restriction through a custom role.

The administrator would:

1. Go to Organization settings > Roles and create or open a custom role.
2. Select an option on the Restrictions tab, such as Block all mobile apps.
3. Turn off anything the assistants shouldn't have before saving. A new role starts with all the capabilities, connectors, and models the organization allows, and access adds up across custom roles.
4. Click "Save."
5. Assign the role to a group and add the assistants to it.
6. On the Members page, set each assistant's role to Custom.

The assistants then have only the access their custom roles give.